The TestChimp MCP listing in the Claude marketplace includes two practical notes about using this QA platform for coding agents. One concerns a companion product: the listing says that TestChimp MCP works best with the TestChimp Claude Code plugin. The other concerns data location, and it reads in full, "Data is hosted in the US."